**When structured JSON from Claude is safe to parse**

An app using Claude API structured outputs should treat the JSON as usable only when Claude completed its reply. The response's `stop_reason` field explains why Claude stopped, and exactly one value signals completion. If the field instead holds something unfamiliar, meaning not `max_tokens`, `refusal` or `schema_enforcement_failed` either, Claude halted for some other reason and the JSON should be left unused. The value that clears the JSON for use is `end_turn`.